Which Anthropic roles can generate data keys on a customer-held Enterprise Frontier Safeguards (EFS) bucket in Amazon S3? Among `ingest`, `read` and `maintenance`, two can: `ingest` and `maintenance` each receive `kms:GenerateDataKey` and `kms:Decrypt`, whereas `read` is limited to `kms:Decrypt`. None of the three grants extends to other keys, because each names only the KMS key built by the Terraform setup, `aws_kms_key.retention`. The grants also hold only for use that goes through S3, a limit enforced by the `kms:ViaService` condition on every one of those statements.